After a busy month, the owner of a bicycle-rental app finds a long list of identical Claude assistants in her account, one for each support ticket. The cause is in the Go handler, which defines the assistant afresh whenever a rider taps "Get help".

With Claude Managed Agents, that pattern is a mistake. An agent (the object holding model, system prompt and tools) is persistent, so `agents.New` does not belong in the request path. The agent is created once, its ID is stored, and each later `sessions.New` call, which starts one run, passes that stored ID.

In the Anthropic Go SDK, `client.Beta.Agents.New` moves to setup code that saves `agent.ID`. The ticket handler calls only `client.Beta.Sessions.New`, with this field in its `anthropic.BetaSessionNewParams`:

```go
Agent: anthropic.BetaSessionNewParamsAgentUnion{OfString: anthropic.String(storedAgentID)},
```

Anthropic's recommended way to create the agent is a version-controlled file synced with the CLI command `ant apply`.